**Briefing for Supervising Attorneys: The Status of Claude for Legal Output**

*Subject.* Claude for Legal (anthropics/claude-for-legal on GitHub) is a set of plugins, agents and connectors for legal workflows. Its README opens with a notice about how plugin output should be treated. This briefing summarizes that notice.

*Everything produced is a draft.* In the README's words, "Every output from these plugins is a draft for attorney review — not legal advice, not a legal conclusion, not a substitute for a lawyer." A lawyer reviews the work, verifies it and takes professional responsibility for whatever leaves the building. The README claims that the plugins speed up that review, and it says equally that they do not replace it.

*Guardrails reflect the draft status.* The README says the plugins are built with four:

- Every citation carries source attribution.
- Defaults on privilege and on subjective legal calls are conservative.
- Assumptions about jurisdiction are surfaced.
- Explicit gates stand before anything is filed, sent or relied on.

*The content is not Anthropic's view of the law.* The README states that the plugins "do not represent Anthropic's legal positions" and describes them as tools that help lawyers analyze issues. A skill may include a checklist item, a suggested framework, a risk flag, or a characterization of case law or regulatory guidance. Each of these is offered as an aid to the reviewing attorney's own analysis and should be read that way.